**Claude Tag API: beta status and eligibility**

The Claude Tag API gives Claude Enterprise organizations programmatic control over Claude Tag in Slack. Claude Tag is a claude.ai product, and the API covers only part of its administration, because some tasks remain in claude.ai. The API is in beta and is tied to the beta header `experimental-claude-tag-2026-10-21`, which is sent as the value of `anthropic-beta`. An organization that isn't a Claude Enterprise organization can't use it.